**The version number didn't change after my update**

An update call can succeed and hand back the same version number the agent already had. In the Claude Managed Agents beta, this means the request made no difference to the current configuration, for example because it set `system` to the prompt already stored. Running this Python call twice with nothing else modifying the agent prints the same number the second time as the first:

```python
result = client.beta.agents.update(
    agent.id,
    description="Writes and reviews code.",
)
print(result.version)
```

Here `client` is the SDK client and `agent` an existing agent. The behavior is called no-op detection.